# Troubleshooting session history results in the TypeScript Agent SDK

These entries cover surprising output from `listSessions()`, which lists past sessions as `SDKSessionInfo` objects, and `getSessionMessages()`, which returns a transcript as `SessionMessage` objects. Both come from `@anthropic-ai/claude-agent-sdk`.

**Sessions from another checkout show up in the list.** The cause is usually git worktrees. If `dir` is inside a git repository, `listSessions()` includes sessions from all worktree paths, since `includeWorktrees` is `true` unless you change it. Switch it off like this:

```typescript
const sessions = await listSessions({
  dir: "/path/to/project",
  includeWorktrees: false
});
```

**`fileSize` is `undefined`.** This field reports the size of the session file in bytes, and it's filled in only for local JSONL storage. Its type is `number | undefined`, so handle the missing value for sessions stored any other way.

**No compact boundaries appear in a transcript.** System messages are excluded by default. Setting `includeSystemMessages` to `true` returns them alongside the user and assistant messages, and no message has `type: "system"` otherwise.

```typescript
const messages = await getSessionMessages(sessionId, {
  includeSystemMessages: true
});
```

**`parent_agent_id` is `null` on a subagent's message.** The field is meant for messages from a nested subagent, meaning one that another subagent spawned, and it holds the `agentId` of that spawning subagent. A `null` is expected for main-session messages, for messages from top-level subagents and for older sessions. The field also requires Claude Code v2.1.202 or later. Because the SDK version tracks the bundled Claude Code version, use an SDK release with the same patch number or a later one.